Two contractors share a project: Priya works on a Mac in Zsh, and Tomas works on Windows in PowerShell. Both have AWS credentials configured, and their client has asked them to run Claude Code against the Amazon Bedrock endpoint that serves Claude in Anthropic's native API shape instead of the Invoke API.

That endpoint is Mantle, and two environment variables switch it on: `CLAUDE_CODE_USE_MANTLE` and the AWS region. Priya uses the Bash or Zsh form:

```bash
export CLAUDE_CODE_USE_MANTLE=1
export AWS_REGION=us-east-1
```

Tomas sets the same values in PowerShell:

```powershell
$env:CLAUDE_CODE_USE_MANTLE = "1"
$env:AWS_REGION = "us-east-1"
```

The AWS credentials must already be set up, since these lines don't supply them. Their IAM identities also need `bedrock-mantle:CreateInference` and `bedrock-mantle:CountTokens`. Each can then run `/status` in Claude Code and look for `Amazon Bedrock (Mantle)` on the provider line.